Protocol writers, clinical researchers and people who work in regulatory affairs are the intended audience for one skill in the Claude for Healthcare plugin. These three groups appear under "Target Users" in the README of the Clinical Trial Protocol skill, the Claude Code skill in the GitHub repository anthropics/healthcare that drafts preliminary trial protocols for drugs and medical devices.